**Worked example: matching a support job to tools in the Zoho Desk plugin for Claude**

The Zoho Desk plugin for Claude supplies MCP tools, which are named operations that Claude can use in Zoho Desk customer support work. This example takes one imagined job and pairs each step with tools from the plugin, going by their names.

*The job:* a support agent wants to find a customer's ticket, read what has been said on it, answer, add a comment and set up follow-up work.

1. **Find the records.** The plugin has three search tools. Here searchContacts suits the hunt for the customer, searchAccounts the hunt for an account, and searchTickets the hunt for the ticket itself.
2. **Retrieve details.** Two tools fetch these records: getContact retrieves a contact and getAccount retrieves an account.
3. **Read the exchange.** Three tools deal with ticket conversations, namely getThreads, getThread and getTicketConversations.
4. **Check existing comments.** Comments have tools of their own, and the two for reading are getTicketComments and getTicketComment.
5. **Answer.** The tool for replies is sendReply.
6. **Add a comment.** A new comment is written with createTicketComment. If the agent wants it reworded, updateTicketComment applies, and deleteTicketComment removes it. With the two reading tools from step 4, these make up the plugin's five comment tools.
7. **Set up the follow-up.** The agent's remaining work becomes a task through createTask.

The order of steps belongs to this example only, since the plugin's marketplace listing presents the tools as a list of names without prescribing a sequence.